**Can I hand the API a fixed tool list for an MCP server myself, and do my allowlist settings still count?**

Yes to both. With the MCP connector's `mcp-client-2026-09-15` or `mcp-client-2026-11-21` beta header, take the `tools` from an `mcp_tool_listing` block (the Messages API's record of a server's tools) and copy them into the `tools` field of that server's `mcp_toolset`:

```json
{
  "type": "mcp_toolset",
  "mcp_server_name": "example-mcp",
  "tools": [
    {
      "name": "echo",
      "description": "Returns the text it receives.",
      "input_schema": {
        "type": "object",
        "properties": { "text": { "type": "string" } },
        "required": ["text"]
      }
    }
  ]
}
```

The API then skips asking that server for tools, so no listing block for it appears. The toolset contains exactly your entries, and `default_config` (set-wide settings) and `configs` (per-tool overrides) are applied to them.